`short_summary`, `category` and `severity` are optional fields of a finding in Claude Code's `ReportFindings` code-review tool, typed in the TypeScript Agent SDK. `short_summary` is a compressed label of at most 60 characters for compact display and requires Claude Code v2.1.212 or later. `category` is a short kebab-case slug for the finding type, such as `correctness` or `test-coverage`, and requires v2.1.199 or later. `severity` rates the finding as `"important"`, `"pre_existing"` or `"nit"` and requires v2.1.328 or later.